A repeated `external_key.failed`, or an `external_key.recovered` with no failure ahead of it, is possible in Claude Platform organization webhooks (beta, Claude API). Either event about a customer-managed encryption key can be missed, so the ones you receive need not alternate. Their `created_at` value is when Anthropic first tried to send the event, and it can include fractional seconds, as in `2026-11-20T09:14:07.482913Z`. It doesn't mark when the key failed or recovered.